# Keeping self-hosted session work from staying on the runner's disk

An idle Claude Code session in a self-hosted environment can be released while its edits exist only on the runner's disk, and **Create PR** on claude.ai/code remains inactive until the branch reaches the remote. Anthropic-hosted sessions avoid this with a Stop hook, one that fires when Claude finishes a response, but self-hosted runners (public beta, Team and Enterprise) come without one. The fix is a script that asks Claude to commit and push whenever uncommitted changes or unpushed commits remain in the project directory. The reference implementation of it is named `stop-hook-nudge.sh`.